Hana, a freelance web developer, keeps several reusable workflows for Claude. Most start without a word, but the one she wrote for deployments paused to ask for her approval, and she suspects she broke something.

The prompt is expected behavior in Claude Code. A skill is a reusable prompt-based workflow, and skills run through the built-in `Skill` tool. That tool can ask for your approval before running a skill that sets `allowed-tools`, `disallowed-tools` or `hooks`, or a skill that comes from an MCP server. Hana's deployment skill sets `allowed-tools` in its frontmatter, which is one of those cases. Permission rules for the tool match on skill names, in this format:

```
Skill(deploy *)
```